**Q: New to Claude Code hooks. What does `"matcher": "Bash"` filter on, and what happens if I leave it out?**

For a `PreToolUse` hook, which fires before a tool call executes, Claude Code compares the `matcher` with the name of the tool being called. The value `"Bash"` limits the group to Bash tool calls, and it catches Monitor commands as well.

```json
{
  "matcher": "Bash",
  "hooks": [
    {
      "type": "command",
      "command": "${CLAUDE_PROJECT_DIR}/.claude/hooks/block-rm.sh",
      "args": []
    }
  ]
}
```

Leaving the matcher out doesn't disable the group. With no matcher, or with `"*"`, the group of handlers activates every time the event occurs, so a `PreToolUse` group is no longer filtered by tool name.